An admin trying to swap a service's credential in a single Slack workspace or channel may find that Claude Tag doesn't allow it there. One cause is a channel rule that supplies the service to that place. In cases like this, the **Connect a different** *service* **credential** row under **Connect new** on the place's page can't be used, and the row itself explains why the change is not possible at that location.